**Q: I'm new to plugin agents. If I copied the ticket-analyzer example from the create-cowork-plugin skill, what would it be told to hand back to me?**

A table and a short explanation. The example `ticket-analyzer` agent, part of the `engineering-workflow` template in Anthropic's knowledge-work-plugins repository, specifies its output format in the agent's prompt. The table has five columns: Ticket, Type, Effort, Dependencies and Priority. After the table, the agent is told to give a brief rationale for the top 5 priorities. The format section of `agents/ticket-analyzer.md` reads:

```markdown
**Output Format:**
| Ticket | Type | Effort | Dependencies | Priority |
|---|---|---|---|---|
| ... | ... | ... | ... | ... |

Followed by a brief rationale for the top 5 priorities.
```